A freezer-facility manager gets a message that a former participant has changed his mind about his samples being kept. Some of them were already analyzed. She needs to know what must go and what can stay.

Under the Section 10.4 guidance in Anthropic's clinical-trial-protocol skill, part of the anthropics/life-sciences repository, a participant may withdraw consent for future use at any time. Specimens are destroyed on request, but data already generated from them may be retained.

The same guidance has the protocol specify storage terms. It names a duration, such as "Specimens stored for up to 15 years" or "indefinitely", and a location, either a biorepository or a sponsor facility. Contact information is kept separately from the specimens, and a participant may be re-contacted for additional studies only if that participant consented.